A parking-payments startup knows its workspace ID and the model it wants to cap, but the update URL asks for one more identifier that the developer can't place.

That identifier is the `rate_limit_id` in the Rate Limits API path `/v1/organizations/workspaces/{workspace_id}/rate_limits/{rate_limit_id}`. It names a rate limit group's entry and looks like `rlt_01NwFawrTvAijwqn8AjKVBPS`. It can be read in two places: the top-level `id` of the group's entry on the organization rate limits endpoint, or the `rate_limit_id` field of the group's entry on the workspace list endpoint. The nested `group.id`, such as `rlg_01Hq7YkP3mZ9dTwRx4cVbN2s`, is a different value.

By default the workspace list shows only groups that already have an override. For a group without one, `GET /v1/organizations/workspaces/{workspace_id}/rate_limits?include_inherited=true` returns the groups whose limits can be set. All these calls need Admin API credentials, and setting limits is not available on Claude Platform on AWS.